The tunnel stack is what you install, on Helm or Docker Compose, to run an MCP tunnel in Claude Enterprise, and its logs are the main diagnostic tool. A few commands, run on each install, read the logs of the tunnel client (`tunnel-client`) and the proxy (`mcp-proxy`). Their output separates three possible sources of a failure: the connection, the certificate, and your own MCP server. For a research preview tunnel in claude.ai, these checks apply only on release 3.0.0 or later.